**Q: I'm new to support metrics. What does Gradient Labs mean by "resolution rate," and why does it care about that number so much?**

At Gradient Labs, which uses Claude to automate customer support for financial institutions, the resolution rate refers to queries handled end to end without human intervention. The company prioritizes it instead of focusing solely on automation percentages. Dimitri Masin of Gradient Labs gave the reason in Anthropic's case study: "We focus on achieving 80-90% resolution rates, which leads to real operational savings." The case study adds that competitors might automate simple queries with minimal impact, whereas high resolution rates translate to substantial time savings for financial institutions.